**Keeping unapproved fixes out of joined data**

A skill further down the line may look only at a row's status, and it must never mistake a suggested match for a completed one. For that reason, rows that a pending fix would join stay unjoined until someone approves the fix. While waiting they carry the value `proposed_normalization` in the `join_status` field, and they become `normalized` after the user says yes and not before. Claude for Manufacturing's `data-consolidate` skill, which builds the plugin's joined dataset, sets this rule in its key normalization step.